**Q: Which Excel functions does Anthropic's xlsx skill ban outright, and what replaces them?**

Six are off limits: `XLOOKUP`, `XMATCH`, `SORT`, `FILTER`, `UNIQUE` and `SEQUENCE`. Anthropic's xlsx skill tells Claude never to use them, for two reasons. The LibreOffice in the skill's runtime, which recalculates the workbooks, cannot evaluate them. A LibreOffice that can evaluate them still fills only the top-left cell of the result, because a file written by the Python library openpyxl carries no spill metadata.

For lookups, the skill's substitute is `INDEX`/`MATCH`. For sorting, filtering and removing duplicates, it has Claude do the work in Python before writing the cells.